**Q: Which origins belong in my CSP's form-action for Continue with Claude? I added auth.claude.com already.**

You need one more. If the Content Security Policy on a server supporting sign-up from your Claude connector has a `form-action` directive, add both `https://auth.claude.com` and the origin of Claude's `redirect_uri` to it, next to the sources you already allow:

```
form-action <your existing sources> https://auth.claude.com <origin of Claude's redirect_uri>
```

The directive can otherwise block the redirect, and the visible symptom is a browser that stays on your page after a form post. Signing in with Claude is in beta, and its endpoints can change, so take the origin from the `redirect_uri` value itself.